Prompt caching reads are priced as a share of a model's base input price, and that share varies by Claude model. It is 2.5% on Claude Fable 5.2, Claude Mythos 5.2, Claude Fable 5.1 and Claude Mythos 5.1. It is 5% on Claude Opus 5.6, Claude Opus 5.5, Claude Sonnet 5.6 and Claude Sonnet 5.5. Other models are charged 10%.